Monday's ticket for a developer at a veterinary-supplies catalog reads, "Get our project allowed to call Claude Opus 5.6." The project uses Claude Models on Google Cloud (Google managed) and isn't approved for zero data retention, so it needs data sharing, a setting that gives Anthropic access to prompts sent to the model and its responses.

The opening step happens in Model Garden: consent to the Advanced AI Safety Addendum for the project. The second step has two forms:

* **Without a private offer:** Open the Claude Opus 5.6 model card, click **Enable**, answer the questions, and accept the terms.
* **With a private offer:** Accept the offer in Cloud Marketplace instead, and enable the model's location with the `enableModel` API.

A `setPublisherModelConfig` request for each location in use then completes the setup.